Restoring an earlier state of a shared page is possible at any time through version history, since each publish is stored as a new version while the link stays the same. For browsing and managing every page a user has made, there is a gallery. Anthropic announced both on June 18, 2026 as part of artifacts, the live web pages built by Claude Code.